# Who Can Get a Credit for JCT on Anthropic Services? A Decision Guide

Every Japanese customer of Anthropic faces the same rate. From April 1, 2026, Anthropic levies a separate 10% Japanese consumption tax (JCT) on the services it provides to customers in Japan, as Japanese consumption tax law requires. What differs between customers is whether an input tax credit, a credit for the consumption tax paid on a purchase, is available.

**Are you an individual paying for personal use?**
No input tax credit is available to you. Individual customers are responsible for the consumption tax themselves. Other services in Japan work the same way, so this treatment is not particular to Anthropic.

**Are you a corporate customer that is subject to consumption tax?**
You can receive input tax credits. The means of doing so is the qualified invoice issued by Anthropic. Ask your tax representative for the details.

**Do you have a question about how your company should treat the tax?**
Questions on consumption tax treatment belong with your company's tax officer or accountant.

| Customer in Japan | Charged 10% JCT | Input tax credit |
|---|---|---|
| Individual, personal use | Yes | No |
| Corporation subject to consumption tax | Yes | Yes, using Anthropic's qualified invoices |

The condition in the second row is part of the rule: the credit is for corporate customers who are themselves subject to consumption tax.